**Q: I've finished sweeping model, effort and thinking for our Claude workload, and I still have a list of other latency ideas. Do I just switch them all on?**

Measure each one first. In a measured latency search, which compares many latency changes to a Claude API workload on an eval, the stage after the model x effort x thinking sweep has two parts.

First, every other change is measured once. Second, you try **combinations**, which are sets of changes switched on together. Those combinations are tried on the best configurations from the sweep, where a configuration is one choice of model, effort and thinking. With four ideas left, you would measure each of the four once and then test sets of them on your best configurations.